To find out which model, workspace or API key has driven an organization's Claude consumption, query the beta Usage and Cost Analytics API. Questions about tokens and numbers of requests go to `GET /v1/organizations/analytics/usage`. Questions about US dollars go to `GET /v1/organizations/analytics/cost`. Historical data from either endpoint can be sliced along dimensions that include `actor`, `product`, `service_tier`, `api_key_id`, `workspace_id` and `model`.